**Q: House style topics in the litigation-legal in-house setup?**

The `/cold-start-interview` skill sets up the litigation-legal plugin from Anthropic's claude-for-legal repository. On its in-house path, the House style pillar (Pillar 3) covers:

- **Board / audit committee memo:** format, tone and cadence. A recent board memo can be shared as an example, and redacted is fine.
- **Reserve memo:** format and approver, with a sample reserve memo as the example.
- **Outside counsel directives:** email format, cadence and budget posture.
- **Privilege conventions:** marking, default posture on subjective calls and review mechanic.
- **Legal hold:** template, issuance protocol and refresh cadence.
- **Escalation:** channel norms and subject-line convention.

Claude is told to walk these questions when the user has no guide or templates to share.